**The object that `client.beta.messages.toolRunner` returns (TypeScript)**

`client.beta.messages.toolRunner({...})` hands back the TypeScript SDK's beta tool runner, a helper that executes Claude's tool requests. That object is itself awaitable, and awaiting it produces Claude's last message. The answer sits in the blocks whose `type` is `"text"`. `getWeatherTool` and `calculateSumTool` are tools defined earlier.

```typescript
const client = new Anthropic();
const runner = client.beta.messages.toolRunner({
  model: "claude-opus-5-6",
  max_tokens: 1024,
  tools: [getWeatherTool, calculateSumTool],
  messages: [{ role: "user", content: "What's the weather like in Paris?" }]
});

const finalMessage = await runner;
for (const block of finalMessage.content) {
  if (block.type === "text") {
    console.log(block.text);
  }
}
```